A grader, in Claude Managed Agents (beta) outcomes, is separate from the agent that does the task and runs in its own independent context window. An outcome is a goal with a rubric, meaning a list of criteria for the finished artifact. Each time the agent completes an iteration, the grader scores it against that rubric and sends the agent the gaps it found, broken down by criterion.